The internal-investigation skill in Anthropic's employment-legal plugin (claude-for-legal repository) warns non-lawyers that responding to a demand, charge or complaint has legal consequences. According to the skill, positions taken in the response are admissions in later proceedings, defenses can be waived inadvertently, and privilege over the underlying investigation can be lost. It adds that agency and demand-letter responses are a place where untrained replies regularly create more exposure than the underlying allegation did.